**Q: Suppose one of our TypeScript pollers grabs an item from the queue and dies before acknowledging it. Is there a setting to get that item picked up again? We self-host sandboxes for Claude Managed Agents.**

There is: `reclaimOlderThanMs` on the work poller, which you create with `new WorkPoller()`. Give it a number of milliseconds, and the poller reclaims work items that were claimed but never acknowledged within that time. A value of `30000`, for instance, covers items left unacknowledged for 30 seconds.

Python's `work.poller()` names the option `reclaim_older_than_ms`, and Go's `environments.NewWorkPoller()` names it `ReclaimOlderThanMs`. The unit is milliseconds in all three SDKs. Managed Agents is a beta feature that uses the `managed-agents-2026-04-01` header.